Token-only requests need no header surgery under Claude API version `2026-10-21`, since a client holds one credential and it can simply be the token. Confirm that it is: when code passes none and both `ANTHROPIC_API_KEY` and `ANTHROPIC_AUTH_TOKEN` are set, the key is used. The token travels in `Authorization`, so removing that header would drop it. In the Python, TypeScript, Go, PHP and Ruby SDKs, delete the old code that stripped `X-Api-Key` for this purpose.